**Adding Skills without being tied to one tool version**

An application that already runs code through the Claude Messages API may want to add Agent Skills (specialized expertise for tasks such as building spreadsheets) while keeping its tool version. That works as long as the version is current, since Skills accept every current release of the code execution tool. `code_execution_20250825` qualifies, and so does `code_execution_20260521`. Switching between them means putting the chosen version's tool `type` into the tool definition. With the Python SDK, a request on `code_execution_20260521` includes:

```python
tools=[{"type": "code_execution_20260521", "name": "code_execution"}]
```